Mei's backend service talks to Zoom on her company's own account. It works perfectly after each deploy, then starts failing about an hour later. She searches the token response for something to renew it with and finds nothing.

This is expected behavior for Zoom Server-to-Server (S2S) OAuth, the flow for backend automation on your own account. An S2S access token lasts 1 hour, and it comes with no refresh token, the credential that Zoom's User OAuth flow returns for renewing access. When the token expires, the app simply requests a new one from `https://zoom.us/oauth/token`. The OAuth flows guide in the Zoom plugin for Claude (anthropics/knowledge-work-plugins) recommends caching the token with a TTL, a time-to-live after which the cached value is discarded. Mei's fix is to cache the token with a TTL and request a fresh one once it expires.